"What happens between my asking and my records changing?" The question comes from an office manager at a dental supply distributor who has been told to tidy an old HubSpot deal. The worked cleanup example for crm-autopilot, a skill in Anthropic's Small Business plugin, answers with six steps:

1. Identify intent, which here is a cleanup scoped to one named deal.
2. Gather context from the deal record, emails and calendar events.
3. Resolve the deal and the contacts involved.
4. Walk the cleanup checklist and produce a review list, writing nothing yet.
5. Stop at an approval gate and wait for the user's reply.
6. Execute the approved items.

A report of what was written follows the sixth step. Because writing comes only after the approval gate, the manager would see each proposal before anything in the deal changed.